Before cutting old turns from a Claude Messages API conversation, or discarding what precedes a `compaction` block, check whether those turns hold an async tool call that will still get a result. Without the call and its earlier results in `messages`, the late result fails with the 400 error ``unexpected `tool_use_id` found in `tool_result` blocks``. An application with a saved copy can reinsert them. One without a copy has to remove all of that call's results, and Claude doesn't receive the removed output.